An advertiser who wants a Meta Ads experiment built around a single variable, measured by a meaningful conversion metric and set up with guardrails, has a dedicated skill for that design work. It belongs to the Claude marketplace plugin Meta Ads Skills - Automations.app, from the developer Automations.app, and its name is meta-ads-ab-test-design.